Changing one model ID is not always enough when moving from Claude Mythos 5 to Claude Mythos 5.2. An application in which the main model, called the executor, uses a second model as its advisor has another name to look at. For a Claude Mythos 5.2 executor only two advisors qualify, and their IDs are `claude-fable-5-2` and `claude-mythos-5-2`. One of those values belongs in the `model` field of the advisor, which is configured for the beta advisor tool.